**Q: Suppose I slip and use some inappropriate language in the claude-code-playground community. What's the mildest thing that can happen under the rules?**

That case matches level 1, Correction, the first of four enforcement levels in the Code of Conduct of anthropics/claude-code-playground. Correction applies to the use of inappropriate language or other behavior deemed unprofessional or unwelcome in the community. The consequence is a private, written warning from community leaders. That warning clarifies the nature of the violation and explains why the behavior was inappropriate. Although the warning itself is private, the document adds that a public apology may be requested.